Sofia, a research software engineer, works in the Claude Desktop app on Windows. Her claude.ai integration's analysis routines are available in a local session, but they are missing when she opens a WSL session. A server she listed in `claude_desktop_config.json` never shows its routines at all.

Both symptoms match Claude Code's limits on MCP skills, the skills that Model Context Protocol servers provide. Local sessions started in the Desktop app support MCP skills, but three kinds of servers are excluded in the app:

- claude.ai connectors in SSH and WSL sessions
- Desktop extensions
- servers from `claude_desktop_config.json`

For the connector's skills, Sofia stays in a local session instead of WSL or SSH. For the other server, its skills won't be supported in the Desktop app as long as it comes from that configuration file.